**Q: What are reviewers looking for in the prototype for an MCP SEP?**

A: The working prototype that a Model Context Protocol Specification Enhancement Proposal (SEP) needs before acceptance should do four things. It should show that the core functionality works the way the proposal describes. It should show that the API design is practical and ergonomic. It should bring edge cases and implementation problems to the surface. And reviewers should be able to run it themselves from setup instructions included with it.

It does not need production quality. A standalone proof of concept, an official SDK branch or fork, integration tests, or a reference server or client can all serve.